**XML tags and prompt maintenance**

XML tags benefit the people who write and look after Claude prompts as well as Claude itself. A prompt structured with tags is more maintainable and easier to debug. Each tag acts as a container that separates one portion of the prompt and carries a name describing its contents, such as `<athlete_information>` for inputs about an athlete or `<sales_records>` for sales data. This advantage comes in addition to the main effect of tags, which is helping Claude parse the different content types in a prompt.